**I keep seeing AES mentioned as a Claude customer. What did they actually get out of it, in numbers?**

Anthropic's AES case study reports three headline results from using Claude via Google Cloud for safety audits. Audit accuracy went up by 10-20%, audit results were generated 96% faster, and audit costs fell by 99%. AES is a global energy company, and the audits in question are the internal safety audits it runs on its operations. All three figures are the ones Anthropic's case study gives for the automated process that AES built with Claude on Google Cloud.